**Q: How much extra token usage should I expect from going multi-agent?**

Roughly 10-15x more tokens than a single agent uses, according to Anthropic's "Building Effective AI Agents" guide. That multiplier drives the guide's advice on resource constraints: when budget or tokens are limited, it recommends single agents or carefully designed parallel workflows, where agents work simultaneously and independently without handing results to each other. It also tells teams to do the math on their expected volume before committing to a complex architecture. The 10-15x figure is stated as an approximate range.